**Trying out a telemetry destination from Rust**

An administrator who wants to run a test against an organization telemetry destination has a dedicated endpoint for it: a `POST` to `/v1/organizations/telemetry_destinations/{destination_id}/test`. The answer is typed `TelemetryDestinationTestResponse`. In Anthropic's Rust SDK, that request is issued by passing `TelemetryDestinationTestParams` to the method called `test` on `client.organization().telemetry_destinations()` and awaiting the call.